Code comments that describe the line below them, PR descriptions loaded with structure, long accounts of root causes, and tours of options that are never taken all go past what a task requires. Claude Fable 5 can produce them, particularly when effort (its intelligence, latency, and cost setting) is at a higher level. They are examples of how the model may over-elaborate when left un-steered.